Knowing that a Claude API feature involves web search, but not what the Java class is called, is a case for a quick shell lookup. Filtering the jar listing of the Anthropic Java SDK by a fragment turns up matching class names, and inspecting a class under `com.anthropic.models.` reveals builder method names. The tools are `jar tf` on the `anthropic-java-core` jar with `grep -i`, and `javap -classpath`.

```
jar tf <anthropic-java-core jar> | grep -i websearch
javap -classpath <jar> com.anthropic.models.messages.WebSearchTool20260318
```